**Matching text without regard to case, or by regex**

To match text while ignoring case in BigQuery, a query writes `LOWER(column) LIKE '%pattern%'`, because that dialect has no ILIKE. Redshift, Snowflake and PostgreSQL accept `column ILIKE '%pattern%'` directly. For regular expressions, Redshift tests `REGEXP_INSTR(column, 'pattern') > 0`, Snowflake calls `REGEXP_LIKE(column, 'pattern')`, PostgreSQL uses the tilde in `column ~ '^regex_pattern$'`, and BigQuery passes raw strings to `REGEXP_CONTAINS(column, r'pattern')` or `REGEXP_EXTRACT(column, r'pattern')`. Anthropic's Data Analyst plugin gathers these forms in its sql-queries skill, in the knowledge-work-plugins repository.